**`security-patterns.yaml` and PyYAML**

`security-patterns.yaml` is one of the rule files that the security-guidance plugin for Claude Code looks for, at user scope, project scope and project-local scope. The plugin can use this file only when PyYAML, the Python package for reading YAML, is importable. If the file is present and PyYAML cannot be imported, the plugin ignores the file. The fix is to switch formats and use `security-patterns.json` instead of the YAML version.